**Saved text that lost its beginning**

A furniture retailer streams long catalog copy from Claude into its content system. To remove duplicates after a pause, the developer filtered out all previously seen output at the parser. Now some saved descriptions begin in the middle of a word.

The filter sits in the wrong place. In Resumable Messages, a Claude Platform beta with the header `resumption-2026-10-08`, each streamed response of a turn starts at `index` 0. The client builds every response's blocks separately, from every delta. That includes deltas marked `"replayed": true`, which carry output that the paused response already returned.

The paused response's incomplete block is left out of `content`, and the resuming stream sends it again from its start. The replayed deltas therefore supply the opening of the description. Skipping them is right only in the display, and only when that output was already shown.